An administrator preparing Claude for Government profiles for Claude Desktop on several operating systems has to write `true` in two different ways. On Linux it appears unquoted, as in `"disableDeploymentModeChooser": true`, because that platform's managed settings file uses native JSON types. On Windows it goes in quotation marks, as in `"disableDeploymentModeChooser"="true"`, and on macOS it sits in a string element, `<string>true</string>`. The rule for macOS and Windows is that all profile values are strings, even those that look like booleans.